**Incident checklist: the Agent Proxy key may have leaked**

Use this checklist for Claude Code's self-hosted Agent Proxy when its key may have reached someone who shouldn't have it.

**Scope check.** Ask whether the exposure stops at the key. If the proxy's other files, its Kubernetes Secrets, or its cloud identity could be affected too, leave this checklist and follow the exposed Agent Proxy machine response.

**Step 1: revoke immediately.** Open claude.ai/admin-settings/cloud-environments (**Organization settings > Cloud environments**) and revoke the key before doing anything else. Requests through the proxy can fail from this point, and runners can exit, until a replacement key is in place.

**Step 2: install and check a replacement.** Have the writing command or script ready before issuing the new key. On a VM, save the key to the existing file and restart the proxy, since the old key is already revoked. In Kubernetes, use a new Secret and wait for the rollout. Run `claude self-hosted-agent-proxy doctor` and read its `API:` line, which should end in `answered and took the agent proxy key`. Then confirm on the proxy's machine that this request settles on `200`:

```bash
curl -s -o /dev/null -w '%{http_code}\n' http://127.0.0.1:8081/readyz
```

**Step 3: rotate saved credentials.** List each Claude Tag bundle that applies to sessions in the key's environment, plus each connector added without a bundle that reaches those sessions. For every saved secret and OAuth sign-in, do the rotation at the issuing service first. Then store the new value or complete the sign-in again.